**Why a diagram link is not approved automatically in Claude Code**

Content can be encoded into the URL of a public diagram renderer, and Claude Code regards a link of that sort as uploading the content to the site. Unless the user requested it, automatic approval is withheld. The rule dates from September 4, 2026, when Claude Code 2.1.261 applied it to auto mode.